A university's IT developer wants a timeline showing when each department group gained or lost a research plugin. She joins feed events to her inventory on the plugin's ID, and the access changes never match.

The relevant event on the Compliance API Activity Feed is `plugin_installation_preference_updated`. It is emitted when an installation setting is set or removed. In the Plugins API for Claude Enterprise, an installation setting controls who can use an organization-owned plugin, for the whole organization or for one group.

Her join fails because this event identifies the plugin by `name` and `marketplace_id`, and not by its `id`. She should index her inventory on the pair of plugin name and marketplace ID, then match these events against that pair to place them on the right plugin's timeline.